A real-estate listing writer logs every model string that its services send. To match those strings to throttles, its developer trims the date suffix with a regular expression and compares the result against a list borrowed from a partner agency.

The Rate Limits API, part of Claude Platform's Admin API, makes the trimming unnecessary. A `model_group` entry describes models that share rate limits, and its `models` field names every model ID and alias that counts against the group. Dated IDs such as `claude-sonnet-4-5-20250929` appear there, and so do undated aliases such as `claude-sonnet-4-5`, so each logged string can be matched as written.

The borrowed list is unreliable. `models` covers only the models that the calling organization has access to, so the partner's list may differ. The developer should read the list from their own organization with Admin API credentials.